**Getting back to the latest message in fullscreen mode**

After scrolling up through a Claude Code conversation with fullscreen rendering enabled, Ctrl+End returns to the newest message and re-enables auto-follow. Ctrl+Home goes the other way, to the very start. Turning the mouse wheel moves a line up or down through the `wheelup` and `wheeldown` keys. These defaults belong to the `Scroll` context: Ctrl+End runs `scroll:bottom`, Ctrl+Home runs `scroll:top`, and the wheel runs `scroll:lineUp` and `scroll:lineDown`.